Suppose an agent has to produce the same report every night, and nobody on the team wants to launch it by hand or look after a separate scheduling system. On a self-hosted Claude Managed Agents server, the feature for this need is the scheduled deployment. It triggers the agent at the times you set, and every run takes place in a fresh session that your server starts.